**Claude Code before v2.1.211: setup tab on Windows**

Claude Code versions before v2.1.211 had a Windows problem in the Chrome integration: the browser tab prompting the user to connect the Claude in Chrome extension could fail to open. Claude Code opens that tab only on the first install of the integration's native messaging host configuration. A Windows user whose setup pages fail to open should update Claude Code.